In a sticky note on his monitor, a developer of a tax-deadline reminder bot has two addresses for the company's trace gateway: a bare IP address, and `https://gateway.example.com/otlp/v1/traces`. He is setting up Claude API tracing and wonders which to paste in.

Neither belongs in the **OTLP endpoint URL** field of an OpenTelemetry destination (the endpoint that receives the Claude API's spans) as written. The field needs a hostname, so the IP address is out. It also takes only the base HTTPS URL, because the API appends `/v1/traces` itself. A path prefix is allowed, so the right entry is:

```
https://gateway.example.com/otlp
```

There is one exception to the appending rule. When the destination has a **Traces endpoint URL** set, the API sends to that URL instead.